**Q: I type `/compact` all day in Claude Code. I figured keybindings only cover built-in actions like submit, so is a hotkey for a slash command impossible?**

It's possible. Claude Code has a `command:<name>` action that runs the command `/<name>`. It is unbound by default, so you pick the key. Write the command name without its slash after `command:`, and put the mapping in a `Chat` block (the context for the main chat input area) of `~/.claude/keybindings.json`:

```json
{
  "bindings": [
    {
      "context": "Chat",
      "bindings": {
        "meta+g": "command:compact"
      }
    }
  ]
}
```

With this in place, `Meta+G` runs `/compact`. Claude Code applies the edit without a restart.